**I'd like a clean slate in the riv2025-long-horizon-coding-agent-demo project. The reset command only clears the build branch, right?**

It removes much more than that. In this archived re:Invent 2025 demo, the command for resetting everything is:

```bash
make reset
```

It deletes the `agent-runtime` branch, where the agent pushes its output, both locally and on the remote. All open `agent-building` issues are deleted too, along with three SSM parameters: `/claude-code/current-issue`, `/claude-code/session-id` and `/claude-code/infra/deploy-state`. The command also empties the S3 buckets and invalidates the CloudFront caches. Because `agent-runtime` is ephemeral, the onboarding guide warns against putting anything you care about on it.